**Compaction covers the whole transcript**

Compaction on the Claude API (beta) is a whole-transcript operation. User messages, assistant messages, tool calls, tool results and even earlier compaction blocks are all flattened into one summary. That scope lets it deal with every kind of context growth, not only the growth caused by tool results. The cost is that compaction is lossy by design: pushed too aggressively, it can discard subtle but critical context, and the importance of that context may only show up later in the task.